**INC-2014 in the On-Call Kit: a fictional incident thread**

Anthropic's GitHub repository anthropics/oncall-kit holds the On-Call Kit, which puts Claude in a team's incident channel. When an alert fires, Claude investigates and posts a first-pass diagnosis with a link behind every claim. A human decides what to do, and Claude then watches the fix land and writes down what was learned. The repository describes itself as a reference implementation that is not maintained and is not accepting contributions.

One of its files, `test-fixtures/corpus/threads/INC-2014.md`, reads like a chat log from an on-call channel. It is sample data. Its heading says so directly:

```
# INC-2014 — 2026-05-16 (FICTIONAL — test fixture)
```

No real incident stands behind the thread. The date, the alert, the engineers Dan Kovac and Priya Shah, and their exchange all belong to a test fixture, and nothing in it should be cited as an outage that Anthropic or any other team experienced.

The invented scenario is a stalled merge queue. An alerts bot reports `mq-stall` firing at 22:40 on 2026-05-16. Dan Kovac writes that the queue has been frozen for 25 minutes because one pull request keeps retrying a semantic conflict in a loop while the coordinator requeues it. He also notes that the CODEOWNERS file assigns `/merge-queue/` to @build-tools, although @infra-runtime "always ends up fixing these." Priya Shah proposes evicting the pull request and capping retries at 3. A last message, marked +52m, reports the pull request evicted, the queue draining and the retry cap merged.

The file carries a "Copyright 2026 Anthropic PBC" notice and the Apache-2.0 license identifier.